**Q: My Claude eval cell missed the quality floor by a hair. Could be noise. Move on to higher effort, or rerun?**

Rerun it. In the cost walk across Claude model tiers and effort levels, a fail normally moves you right, to more effort on the same model. When the miss lies inside the noise bar of the floor (the noise measured from baseline repeats), re-test the cell before taking that step.

A false fail is the cheaper of the two mistakes, because its effect is to send the walk one cell to the right. A false pass is worse, since it sets the cost to beat and can prune the real winner. The re-test rule covers the cheaper case.